**`requires_action` at the budget in async-tool sessions**

`requires_action` may be the first idle signal that a budgeted Claude Managed Agents session (beta) gives when it has async tools, arriving ahead of `budget_reached`. You respond with a confirmation or a tool result. The session can then return to `running` with no model request being made, and afterward go idle with `budget_reached`, the stop reason for a session paused at its spend cap.